`pom.xml` is the Maven build file of the Claude API Java quickstart. It declares `modelVersion` 4.0.0 and identifies the project as `com.example:quickstart`, version `1.0-SNAPSHOT`. Its properties set `maven.compiler.release` to 25 and the source encoding to UTF-8. The only dependency is the Anthropic Java SDK, `com.anthropic:anthropic-java`, at version 3.27.0.

```xml
<project xmlns="http://maven.apache.org/POM/4.0.0">
  <modelVersion>4.0.0</modelVersion>
  <groupId>com.example</groupId>
  <artifactId>quickstart</artifactId>
  <version>1.0-SNAPSHOT</version>
  <properties>
    <maven.compiler.release>25</maven.compiler.release>
    <project.build.sourceEncoding>UTF-8</project.build.sourceEncoding>
  </properties>
  <dependencies>
    <dependency>
      <groupId>com.anthropic</groupId>
      <artifactId>anthropic-java</artifactId>
      <version>3.27.0</version>
    </dependency>
  </dependencies>
</project>
```